`agent_with_overrides` values in Claude Managed Agents (beta) are full replacements. Whatever a session create request sets for an overridable field takes the place of the agent's value entirely, with no merging. The consequence for `tools` is that the override has to name every tool the session should have. An override listing only one new tool leaves the session with only that tool.